**`serveStdio` in the TypeScript MCP SDK**

`serveStdio` serves a TypeScript Model Context Protocol (MCP) server over stdio. Its first argument is a factory function that creates the server, such as `buildServer` in the weather example, which makes an `McpServer` and registers the tools on it. The second argument is an options object, where `onerror` receives errors. The weather server logs both errors and its startup message with `console.error`:

```typescript
serveStdio(buildServer, {
  onerror: (error) => {
    console.error("Weather MCP Server error:", error);
  },
});
console.error("Weather MCP Server running on stdio");
```